Priyanka's bug-tracker connector signs people in without trouble on claude.ai and in Claude Desktop, but a developer working from Claude Code reports that sign-in fails. Her authorization server knows only the one client she created for Claude.

She uses Anthropic-held client credentials (`oauth_anthropic_creds`), where the developer creates an OAuth client and enters its ID and secret in the developer portal. That client is shared by claude.ai on the web, Claude Desktop, Claude mobile and Cowork. Claude Code doesn't use it.

Claude Code identifies itself with its own Client ID Metadata Document (CIMD) and uses a loopback redirect, an address on the user's own machine. Priyanka has to plan for it separately: her authorization server must accept that CIMD client and match the loopback redirect regardless of port, for `localhost` as well as `127.0.0.1`.